The maintainer of an open-source mapping library keeps project instructions in a file named `CLAUDE.md`. Contributors keep adding to it, and she wants a short Python script that tells her how large the file is in Claude's terms.

The Anthropic Python SDK exposes the Claude API's token counting endpoint as `client.messages.count_tokens`. To measure a file, she reads its text and passes it as the content of a user message:

```python
from anthropic import Anthropic

client = Anthropic()
resp = client.messages.count_tokens(
    model="claude-opus-5-6",
    messages=[{"role": "user", "content": open("CLAUDE.md").read()}],
)
print(resp.input_tokens)
```

Any string can go in the `content` position, so the same call measures text built in memory. The result applies to the model named in the request, which is why `model` should match the ID she uses for inference, in this case `claude-opus-5-6`.